Version history, code review, rollback and an audit trail come with every agent at the legal document delivery company ABC Legal because of one rule: an agent changes only through a pull request that someone has approved. The rule works because each agent's prompt, tools, schedule, credentials and memory are written into configuration files, stored in git next to the company's software. ABC Legal applies this practice to the agents it runs on Claude Managed Agents.